**Q: Ran `mrtr_roots` in the MCP Inspector, no dialog appeared. Bug? And what's `mrtr_edge` for?**

That is the expected behavior. Both tools come from the Inspector's test config `test-servers/configs/mrtr-showcase-http.json`, a modern (2026-07-28) server that demonstrates multi-round tool results (MRTR), in which a tool returns `input_required` and the client retries the call after answering an embedded request.

`mrtr_roots` embeds a `roots/list` request. The Inspector answers it silently from your configured roots, so the pending-request modal that an elicitation round would open never appears.

`mrtr_edge` exercises two lopsided rounds in sequence: first a round carrying only `inputRequests`, then a round carrying only `requestState`.